To economize on tokens, a Claude skill does not load all of its content at once. Only the name (up to 64 characters) and description (up to 1024 characters) stay visible at all times. The skill's instructions come in once the skill is relevant, and its scripts and files are brought in during execution, as they are needed. This three-stage sequence of metadata, instructions and resources is called progressive disclosure.